**I'm writing error handling for our Claude for Government Analytics API client. What does a failure look like, and what should I log in case we need help from Anthropic?**

An error response is JSON and contains an `error` object. That object has a `message`, and it can also have a `code` and a `request_id`. Because those two aren't guaranteed, treat them as optional when you parse the response.

Log the HTTP status, the `message`, and the `code` and `request_id` when they're present. The `request_id` is the value to give your Anthropic representative. Some errors are recognized by a code, such as `beta_header_required` or `query_timeout`, and others by message text, such as `invalid or revoked admin API key`, so keep both fields.